A university lecturer preparing a talk on automation wants to explain why anyone would use several AI agents when one capable model already exists. A student has asked her whether a smarter single model wouldn't always be enough.

Anthropic's guide "Building Effective AI Agents" makes an argument she can quote. It says intelligence reaches a threshold where "multi-agent systems become a vital way to scale performance" because "groups of agents can accomplish far more" than individuals. The guide draws the comparison to human organizations, where groups achieve things individuals can't. A multi-agent system here means several specialized agents that divide a task and have their results synthesized. The guide offers this as the key insight alongside internal Anthropic research on complex tasks that pursue multiple independent directions at once.